A moving company's quote assistant needs an agent, an environment and a memory store. The GitHub Actions deploy created some of them and then failed, and the step that saves state afterward was skipped.

`ant apply`, the `ant` CLI command that builds Claude API resources from files, still records what it created when it fails partway. That record is the lockfile, `claude-lock.json`. If it never reaches the default branch, the next run creates those new resources again, or refuses to apply if the failed run also updated one.

The commit step is therefore marked `if: always()`, so that it runs even after a failed apply. The job also needs `contents: write` to push the commit:

```yaml
permissions:
  contents: write
steps:
  - name: Apply
    run: ant apply --yes .
  - name: Commit the lockfile
    if: always()
    run: |
      git diff --quiet claude-lock.json && exit 0
      git config user.name "github-actions[bot]"
      git config user.email "github-actions[bot]@users.noreply.github.com"
      git commit -am "Update claude-lock.json [skip ci]"
      git pull --rebase
      git push
```